"Run the build" is the notebook cell that builds the wiki in the knowledge-wiki quickstart, found under `managed-agents/knowledge-wiki` in the anthropics/claude-quickstarts repository. The quickstart reads a document corpus once into a markdown wiki kept in a Claude Managed Agents memory store, and that whole build happens in this one long cell. As it runs, the cell prints each phase and each thread when it starts. The quickstart's setup skill, `skill.md`, instructs Claude to tell the user to start the cell and check back later rather than watch it.